`BetaRefusalFallbackHandler` attaches refusal fallback to a client in the Anthropic C# SDK, so that another model can serve a declined request. It lives in `Anthropic.Helpers` and is meant for platforms other than the Claude API and Claude Models on Google Cloud (Anthropic managed). It goes into the `Handlers` of the platform's client, illustrated below on `AnthropicClient`, and holds its own `Fallbacks` list. A `claude-sonnet-5-5` request that sends `between_tools` can't use it.

```csharp
new AnthropicClient {
    Handlers = [new BetaRefusalFallbackHandler { Fallbacks = [new("claude-opus-4-8")] }]
}
```